**Fields of a browser use `tool_use` block**

A `tool_use` block from the Claude API's browser use tool (`browser_toolset_20260801`) describes one browser action. Its `name` is the member tool, the specific action such as `navigate`. It carries `"toolset_name": "browser"` to mark the toolset it belongs to. Its `input` contains only the parameters of that member, and no `action` field appears there.

```json
{
  "type": "tool_use",
  "id": "toolu_01NRLabsLyVHZPKxbKvkfSMn",
  "name": "navigate",
  "toolset_name": "browser",
  "input": { "url": "https://example.com/docs" }
}
```